Priya took over as tenant administrator for a transit authority's Claude for Government deployment. Reviewing the **Config** page in the admin portal, she finds that inactive members stay signed in for 1,440 minutes, although the default she expected was 12 hours, and her predecessor says he never touched the value.

The number belongs to **Session idle timeout**, the setting for all products that decides how long a member can be inactive before being signed out. Its current default is 720 minutes (12 hours), but the earlier default was 24 hours. Tenants that were using that earlier default kept it as a saved value of 1,440 minutes. If Priya prefers 12 hours, she can set the tenant's value to 720, which falls within the allowed range of 15 to 40,320 minutes.